Callum is replacing hand-written HTTP requests in a Rust backend for a fitness app. Two of them read and change a Google-related setting on one person's profile, and he wants typed SDK calls in their place.

The Anthropic Rust SDK exposes these through a deeply nested beta client, `client.beta().user_profiles().providers().google().data_controls()`. It has two methods, and both target `/v1/user_profiles/{user_profile_id}/providers/google/data_controls`. `retrieve(DataControlRetrieveParams)` sends `GET` to read the data controls, and `update(DataControlUpdateParams)` sends `POST` to change them. Each returns `BetaGoogleManagedDataControls` when awaited.

```rust
// get: DataControlRetrieveParams
client.beta().user_profiles().providers().google().data_controls().retrieve(get).await

// set: DataControlUpdateParams
client.beta().user_profiles().providers().google().data_controls().update(set).await
```

With one return type for both calls, Callum can pass either result to the same function.